**Newest Fable or Mythos on Amazon Bedrock for mid-chat system messages?**

*We're on Amazon Bedrock, not `bedrock-runtime`. What's the latest Fable or Mythos where `role: "system"` messages work mid-conversation?*

Version 5.1 for both families. Amazon Bedrock offers mid-conversation system messages through the Messages API on nine models: Claude Fable 5.1, Claude Fable 5, Claude Mythos 5.1, Claude Mythos 5, Claude Opus 5.5, Claude Opus 5, Claude Opus 4.8, Claude Sonnet 5.5 and Claude Haiku 5.5.

Claude Fable 5.2 and Claude Mythos 5.2 are missing from that set, as are Claude Opus 5.6 and Claude Sonnet 5.6, and Managed Agents isn't listed for Amazon Bedrock. Amazon Bedrock (`bedrock-runtime`) is a separate listing with its own models, available through InvokeModel only, not Converse.